The dcf-model skill in Anthropic's financial-services repository includes an income statement template for its discounted cash flow (DCF) sheet. It starts with Revenue and Gross Profit, then lists S&M, R&D and G&A expenses, each projected as a percentage of revenue. EBIT is gross profit minus total OpEx, taxes are EBIT times the tax rate, and NOPAT (net operating profit after tax) is EBIT minus taxes. The template's first projected column shows:

```
S&M         =E29*0.15
Total OpEx  =E36+E37+E38
EBIT        =E33-E39
Taxes       =E41*$E$24
NOPAT       =E41-E43
```